**Q: In auto mode, my Claude Code hook on the `Agent` tool gets a short note in `content` where the subagent's report used to be. Where did the report go?**

It went through a separate tool call. On Claude Code v2.1.271 or later, a subagent that runs with the `SubagentHandback` tool, which Claude Code provides in auto mode, delivers its report through that tool and doesn't return it as text. The `content` field of the `completed` result then carries only a short note about the hand-back.

To read the report, match a `PreToolUse` or `PostToolUse` hook on `SubagentHandback` and read `tool_input.message`. In a Python command hook:

```python
import json, sys

data = json.load(sys.stdin)
report = data["tool_input"]["message"]
```